**We unpaused an agent on self-hosted Claude Managed Agents, sent it nothing, and later it started a turn by itself. How is that possible?**

One cause is a workflow run ending. An unpaused agent's own sessions normally wait for a message or for the answer to an open call. When one of a session's workflow runs ends after the unpause, for example by reaching its time limit, the agent can begin a turn without any message.

You prevent this before unpausing. End the runs of each session, then wait until they no longer appear in the list of open runs. Send the unpause request only after those runs have left the list.